**Detecting PII, PHI, CHD, and authentication data in Claude Enterprise prompts and files**

Prompts and uploaded files in Claude Enterprise can be analyzed for potential exposure of personally identifiable information (PII), protected health information (PHI), cardholder data (CHD), and authentication data. Fortinet's data security posture management integration does this analysis and gives security teams alerting, auditability, and visibility for AI usage. It connects through the Claude Compliance API, Anthropic's API for monitoring Claude activity from security platforms, and a Fortinet setup guide describes the connection.